A colleague originally launched the stack for a comic-book pricing tool with extra `-f` options, and now another developer has to make new email settings take effect. The agents run on self-hosted Claude Managed Agents with Docker Compose.

The restart needs the same `COMPOSE_FILE` value or `-f` options that started the stack, so he asks for them first. He also opens a terminal where no `ANTHROPIC_`, `CMA_`, `SSL_CERT_` or proxy variables are set. Then he recreates the service and checks it, adding those options to each command if the stack uses them:

```bash
docker compose up -d --force-recreate cma-server
docker compose ps cma-server
```

The second command should show `healthy`. If it doesn't, `docker compose logs migrate cma-server` is the place to look. A restart fails any risk detection check that is running.